**My CLAUDE.md has grown into a huge manual with PR review checklists and database migration steps. Does that cost me anything when I'm just fixing a typo?**

Yes. Claude Code loads CLAUDE.md into context at the start of each session, so every line of those PR review and migration instructions takes up tokens even when your task has nothing to do with them.

Move the workflow-specific material into skills. A skill is loaded on demand, only when it is invoked, so the migration steps enter context when the skill is used and stay out the rest of the time. That keeps your base context smaller. The target to aim for is a CLAUDE.md of fewer than 200 lines that holds only the essentials.